**When a scheduled task stops after GitHub expires**

Skipped runs, or a task that has switched itself off, can come from a missing or expired GitHub connection. What you must do depends on how long the connection has been gone. Within 72 hours, reconnecting GitHub is the only step, because running resumes automatically. Past 72 hours the task has been turned off, so reconnecting alone does not restart it, and you also need to turn it on again. This is how Claude Code cloud scheduled tasks, the research preview feature formerly named routines, handle a lost GitHub connection.